`session_thread_id` is the field that tells a client which session thread a request came from in a Claude Managed Agents (beta) multiagent session, where each agent works in its own thread. When a subagent needs something from your client, either permission to run a tool call or the result of a custom tool, the server cross-posts the event to the primary thread. The primary thread is the session-level event stream at `/v1/sessions/{session_id}/events/stream`. The cross-posted event carries `session_thread_id`, which names the subagent thread that raised the request.